The JFrog plugin for Claude Code has four groups of key capabilities:

- Checks on artifacts: vulnerability scanning, provenance verification and curation checks.
- Governance of MCP tools and AI assets.
- Visibility into build and artifact metadata.
- Project administration tasks, such as repository creation and permission management.

JFrog makes the plugin, which connects Claude Code to the JFrog Platform.